Fetching meeting summary templates in Zoom does not involve a dedicated scope, according to the granular OAuth scopes reference in the Zoom plugin for Claude (repository anthropics/knowledge-work-plugins). "Get meeting summary templates" lists `user:read:settings` and `user:read:settings:admin`, borrowed from the user settings scopes. Those settings scopes, each available unsuffixed or ending in `:admin` or `:master`, are `user:update:settings` for "Update user settings" and `user:read:settings` for "Get user settings".